**Seeing which project settings files will load**

Before trusting a folder, a Claude Code user can now see by name the project settings files that are about to be loaded. At launch, the ones that run commands are also marked. In `/cd` the files are named too. This information appears in the folder trust prompt, as improved by Anthropic in Claude Code 2.1.326.